**Is `egress.swap_header_names` additive? I figured I could list just `X-Api-Key` and keep the built-in behavior on self-hosted Claude Managed Agents.**

It isn't additive. `egress.swap_header_names` (environment variable `CMA_EGRESS__SWAP_HEADER_NAMES`) names the request headers in which the egress gateway can put a credential's value, and its default is `Authorization`. Your own list replaces that default entirely. With only `X-Api-Key` listed, `Authorization` is no longer a header the gateway can fill.

Write both names, `Authorization` and `X-Api-Key`, plus any other header you need. The setting belongs only in a configuration that has `egress.gateway_enabled: true`; without that, the server doesn't start.